**Q: Dx Xaf plugin: which skills come with it?**

The Claude marketplace listing for Dx Xaf, a plugin for DevExpress XAF (eXpressApp Framework), names these six skills among its contents:

- devexpress-xaf-appearance covers the Conditional Appearance module for dynamic UI styling.
- devexpress-xaf-application-model changes or explains the Application Model and its .xafml files.
- devexpress-xaf-business-logic implements CRUD (create, read, update, delete) operations and business logic with IObjectSpace.
- devexpress-xaf-business-logic-xpo holds the XPO-specific CRUD and business logic patterns.
- devexpress-xaf-business-model designs business model classes with EF Core or XPO.
- devexpress-xaf-controllers covers Controllers and Actions for UI logic and user interaction.

One of the six, devexpress-xaf-business-logic-xpo, is described as a sub-skill of devexpress-xaf-business-logic.